**Q: I really need a revised tool definition in a live conversation, strictly append-only, using only `mid-conversation-tool-changes-2026-07-01`. Possible?**

Strictly, yes, by treating the revision as a different tool. On the Claude API, preserved-thinking models such as Opus 5.5+ invalidate thinking when a tool definition already sent is edited, so you introduce a new name instead:

1. Declare the revised tool under a new name with `defer_loading: true`.
2. Announce the new name with `tool_addition`.
3. Withdraw the old name with `tool_removal`.

The new name is needed because `tool_addition` under this beta works by reference and cannot redefine an existing tool. Be aware that this route is not the recommendation. Where `inline-tools-2026-09-15` is unavailable, the simpler and recommended answer is to freeze each tool's text for the life of the conversation.